**`client.beta().sessions().resources().list()` and its PHP and CLI equivalents**

`client.beta().sessions().resources().list()` is how Java and Rust code lists the resources of a Claude Managed Agents (beta) session, including mounted GitHub repositories. PHP writes the operation as `$client->beta->sessions->resources->list()`, and the CLI command is `ant beta:sessions:resources list`. All three stand for `GET /v1/sessions/{session_id}/resources`, which returns each resource's `id` for use in updates.